# AI Fluency for students: what the course is

AI Fluency for students is a course on Claude Academy. It helps students develop AI fluency skills for three purposes, namely learning, career planning and academic success, and it does so through responsible collaboration with AI. The course is listed at 3 hours and contains 1 quiz.

Its starting point is that having tried AI and being fluent with it are different things. Many students have already asked an AI tool for help with an essay or a problem. Fluency goes further: the course teaches students to work with AI effectively, efficiently, ethically and safely, both in their studies and in their careers.

The organizing model is the 4D Framework, named after its four parts:

1. Delegation
2. Description
3. Discernment
4. Diligence

AI Fluency for students takes these four Ds and applies them to student life. Shortcuts and prompt tricks are not the focus. The framework is used instead to build skills that last.

The framework has named authors. The course is based on The AI Fluency Framework by Dakan and Feller, and it came out of a long partnership between Anthropic and those two professors. Rick Dakan is from Ringling College of Art and Design, and Joseph Feller is from University College Cork.

By the end, a student should be able to explain what AI Fluency means, say why it matters for their academic and professional future, and apply the four Ds to their own AI interactions.